**A colleague told me Claude can show what we're spending on ClickHouse Cloud, not only query the data. Is that true?**

Your colleague is right. Reviewing billing costs is among the things that the ClickHouse connector for Claude supports, according to its page in the Claude marketplace. The connector links Claude to ClickHouse Cloud, and its tool list includes `get_organization_cost`. You ask about costs through natural conversation, in the same way that you would ask Claude to browse your databases, run a read-only SQL query or check on service backups with this connector.